The `/legal-hold` skill in Anthropic's `litigation-legal` plugin (repository anthropics/claude-for-legal) accepts a matter slug, the matter's short identifier, and one mode flag:

```
[slug] [--issue | --refresh | --release | --status]
```

When no flag is given, it prompts the user. Passing `--status` without a slug makes it read the matter log `_log.yaml` and produce a hold report covering the whole portfolio of matters.